**Where do I find out what went wrong when a Managed Agents session gives up after retries? I want details for the on-call alert.**

Fetch the session itself. A `session.status_idle` event whose `stop_reason.type` is `retries_exhausted` marks a terminal failure, so leave the stream loop first and then read the error state with `sessions.retrieve()`. In TypeScript:

```ts
let failed = false
for await (const event of stream) {
  if (event.type === 'session.status_terminated') break
  if (event.type === 'session.status_idle') {
    if (event.stop_reason.type === 'requires_action') continue
    failed = event.stop_reason.type === 'retries_exhausted'
    break
  }
}
if (failed) {
  const s = await client.beta.sessions.retrieve(session.id)
  console.error(s)
}
```

Feed the retrieved session into your alert. Recording the stop reason before the `break` matters here, since `end_turn` and `budget_reached` leave through the same exit.